**Risk detection flagged one of our agents. What's the order of operations?**

*I'm the admin for our self-hosted Claude Managed Agents setup and just got my first flag. Where do I even start?*

Work through four steps. Open the agent's findings, read the finding, apply the fix, and then update the sessions that the agent already has. Together these show you what happened and stop it from recurring.

As an example, take a support triage agent with a high-risk session. It was flagged because it followed instructions that someone had hidden inside a ticket. As the administrator, you would open its findings, check the evidence from the transcript, turn off the tools that it doesn't need, and finish by updating or archiving its existing sessions, since those keep their original tools.